How well a model responds on a given task depends significantly on the quality of the prompt, in Anthropic's account. Its wording is that "prompt quality plays a significant role in how successful a model's responses are for a given task." To help developers write prompts, evaluate them, and optimize them more efficiently, Anthropic offers a set of tools in the Anthropic Console.